Whatever spelling of the provider's resource name an admin types into Claude's admin settings is the spelling Claude Tag sends to Google Cloud, unchanged. With Google's default configuration, a leading `https:` makes no difference, because the provider's own resource name is accepted either way. The spelling matters once someone pins a specific value, which then has to match what was typed. The setting involved is allowed audiences on the workload identity pool's OIDC provider, and the recommended choice is keeping its default.